Even a run with no failures can spend much of its money on very few tasks. One measured example: of 20 research problems, a mere two were responsible for 43% of the total. A developer who estimates Claude API costs from the median task misses this skew. The handful of costly tasks forms the workload's tail, and model comparisons made for cost reasons should be priced against it.